An app's operator service account lives in the developer's Claude organization and represents no human user. Under Linked billing, the Claude Platform OAuth beta feature that lets customers pay for their Claude usage, the app's back end sends customers' Claude API requests as this account. It is the only account able to bill linked customers. A customer's own OAuth access token counts as this account, with billing restricted to that one customer.